The volunteer who maintains a community choir's rehearsal planner has already stored the OAuth credentials for the group's shared-calendar MCP server in a vault. Her Python code still creates sessions with only an agent and an environment, and she can't see where the login is supposed to go.

In Claude Managed Agents (beta), a vault holds OAuth credentials for MCP tools that require authentication, and it is attached when the session is created. The Python SDK takes a list named `vault_ids` beside the agent and environment IDs:

```python
vault_session = client.beta.sessions.create(
    agent=agent.id,
    environment_id=environment.id,
    vault_ids=[vault.id],
)
```

Here `agent`, `environment` and `vault` are resources she created separately. Anthropic refreshes the tokens for her. On Amazon Bedrock, most session samples like this one need changes.